**A Workspace's life as seen through `anthropic_workspaces`**

The `anthropic_workspaces` data source of the Anthropic Terraform provider reports each Workspace through read-only attributes. Several of them mark stages in a Workspace's life.

**Creation.** `created_at` records when the Workspace was created, as an RFC 3339 datetime string. Within `data_residency`, the attribute `workspace_geo` names the geographic region for workspace data storage. Its available value is "us", and it is immutable after creation.

**Ordinary use.** The Workspace is represented in the Anthropic Console by the hex color code in `display_color`. Its `allowed_inference_geos` list holds the permitted inference geos, with `["unrestricted"]` standing for the API value "unrestricted", which allows all geos. Requests that omit the geo parameter receive `default_inference_geo`, either "global" or "us". While the Workspace is not archived, `archived_at` is `null`.

**Key attachment.** An organization with customer-managed encryption keys (CMEK) enabled can create a key configuration with the External Keys API and set its ID as the Workspace's `external_key_id`. Data stored for the Workspace is then encrypted with the referenced key. The field is write-once, so the attached key cannot be detached or replaced.

**Key rotation.** New key material comes from rotating the underlying key on the cloud KMS. The `external_key_id` stays the same through a rotation.

**Archiving.** Once the Workspace is archived, `archived_at` holds an RFC 3339 datetime string giving the time it happened.